Phase-driven prompts are a design pattern in Anthropic's archived riv2025-long-horizon-coding-agent-demo. The system prompt structures the agent's work into phases. Phase 2a writes the AWS CDK infrastructure code and stubs, the agent then waits for CI/CD, Phase 2b writes the full handlers, and Phase 3 builds the frontend. According to the repository's onboarding guide, the agent, which runs on `us.anthropic.claude-opus-4-6-v1` via Amazon Bedrock, is incentivized by phase completion and not by instructions alone. The guide calls "incentives over instructions" the most important design lesson in the codebase.